A community manager returns from a long weekend to a pile of LinkedIn replies and tags. He wants help sorting them and answering the ones that matter.

The Ordinal connector for Claude, which works inside a workspace on the Ordinal social media platform, can triage LinkedIn comments and @mentions, and it can reply or react from connected accounts. One condition applies: LinkedIn comment and mention monitoring is available only on workspaces where it is enabled. If it is not enabled on his workspace, monitoring is not available there.

Where it is enabled, he can ask Claude to go through the comments and mentions. The connector's tools include:

```
ordinal_list_linkedin_monitoring_comments
ordinal_list_linkedin_monitoring_mentions
ordinal_list_linkedin_monitoring_posts
ordinal_get_linkedin_mention
```